A different department owns the identity provider at a construction firm, and it won't let a developer change the metadata it publishes. The developer's bid-estimating MCP server, reached through an MCP tunnel in Claude Enterprise, still needs working OAuth sign-in.

**Tunnel OAuth configuration** fits. It is a connector setting that holds the OAuth URLs, so the authorization server's metadata and the MCP server's `/.well-known/oauth-protected-resource` document stay unchanged. Choose it in any of these cases:

- Clients on your own network read either metadata document to sign in.
- You can't edit both documents.
- You prefer no tunnel hostnames in them.
- The authorization server adds its own issuer to the redirect after sign-in, as Keycloak does.

The second case describes this firm. The cost is a new connector, so members who were already connected have to connect again. The method also needs a tunnel route to the authorization server.